A regulatory affairs specialist at a small drug company has a draft trial protocol in which harms and benefits are scattered across several pages, and she wants one place where a reader can see both and how they were weighed. The clinical-trial-protocol skill, a Claude Code skill in Anthropic's anthropics/healthcare repository on GitHub, sets out such a place. Its Step 2 file, "Clinical Protocol Foundation" (`02-protocol-foundation.md`), tells Claude to write protocol Section 2.3, Risk/Benefit Assessment, in three subsections:

- A. Known Potential Risks, covering immediate and long-range risks
- B. Known Potential Benefits, covering immediate and long-range benefits
- C. Assessment of Potential Risks and Benefits, covering the risk-benefit balance and risk minimization strategies

Risks and benefits are listed first and weighed in subsection C. The skill's README warns that its output is a preliminary protocol and does not constitute official FDA or IRB determination or approval.